**Q: I swapped the npm package over to the Claude Agent SDK. My TypeScript files import `query`, `tool` and `createSdkMcpServer`. Do I have to touch those lines?**

You do. Each import that points at `@anthropic-ai/claude-code`, the old Claude Code SDK package, has to point at `@anthropic-ai/claude-agent-sdk` instead. For the three names you listed, only the module string is different:

```typescript
// Before
import { query, tool, createSdkMcpServer } from "@anthropic-ai/claude-code";

// After
import { query, tool, createSdkMcpServer } from "@anthropic-ai/claude-agent-sdk";
```

Search the whole project for the old package string so that no file is missed. Imports are one step of the migration; you should also check `package.json` and review the v0.1.0 breaking changes.